For one tricky Claude request in a sheet music search tool, Omar wants two extra debugging functions on top of the one his client already runs. The constructor takes a list, so he is about to pass a list again.

In the Anthropic Python SDK, `with_middleware()` takes each added middleware (a function that runs around the send) as its own argument:

```python
from anthropic import Anthropic


def make(name):
    def middleware(request, call_next):
        print(name)
        return call_next(request)
    return middleware


first, second = make("first"), make("second")
client = Anthropic(middleware=[make("client")])
debug_client = client.with_middleware(first, second)
```

The call returns a copy of the client. In that copy the client's middleware comes first and the added middleware comes last, so each attempt through `debug_client` prints `client`, `first`, `second`. The copy shares the client's HTTP client, so Omar doesn't close it.